Sofia, a solo in-house counsel at a film production company, got a strong NDA review from Claude and wanted to store the process for next time. She found that skills, the Claude feature that saves a workflow for reuse, are off for her.

Her fallback is the message that started the review. That first message already spelled out the work: review the attached NDA against the playbook in the project, lead with a recommendation, quote each clause with its section number, rate the risk, write "no clause found" where nothing addresses a position, and end with sources and assumptions. When skills are off, Sofia keeps that message and reuses it. For the next NDA, she starts a chat in her NDA playbook project, attaches the new draft, and sends it again.